**Reaching Claude Platform on AWS, or Vertex in the EU, from PHP**

A PHP application aimed at the EU region on Vertex got that option on 2026-04-10, in Anthropic PHP SDK 0.14.0. Uploads followed on 2026-04-14, when version 0.15.0 enabled the client's upload methods and switched the Bedrock Mantle client to an auth header. For Claude Platform on AWS, support came on 2026-05-11 in the form of the AWS client, added by version 0.21.0.